**Delegation decisions and the five roles**

Delegation decisions, meaning choices about what creative work to hand to AI, tend to collect around five recognizable roles, according to Claude Academy's AI Fluency for Creative Work course. The course makes this point at the end of its Delegation and Diligence lesson. The lesson that follows gives the vocabulary for the roles and asks where your own practice already sits.